Bea runs build tooling for a backend team. Pull requests collect review comments on machine-written files, lockfiles and lint errors that the pipeline already catches. One-off helper scripts also draw more attention than they deserve.

With Code Review in Claude Code, she lists paths and finding categories to skip in `REVIEW.md`, the review-only instructions file. Common candidates are generated code, lockfiles, vendored dependencies, and whatever CI enforces, such as linting or spellcheck. The scripts warrant some review, so they get a higher bar:

```markdown
## Do not report

- Anything CI already enforces: lint, formatting, type errors
- Generated files under `src/gen/` and any `*.lock` file

## Higher bar

In `scripts/`, only report if near-certain and severe.
```

Some instructions of this kind need the root file on a protected default branch, so Bea commits them there.